**Review checklist for a finished initiating-coverage project**

This checklist applies the criteria of the initiating-coverage skill, from Anthropic's financial-services GitHub repository, to a completed project. The skill is meant for first-time comprehensive coverage of a company and aims at institutional quality, with JPMorgan, Goldman Sachs and Morgan Stanley as its benchmarks.

**Part 1: Are the files where the recommended layout puts them?**
- `Task1_Research` holds `[Company]_Research_Document.md`.
- `Task2_Model` holds `[Company]_Financial_Model.xlsx`.
- `Task3_Valuation` holds `[Company]_Valuation_Analysis.pdf`.
- `Task4_Charts` holds 25-35 files, such as `chart_01.png`.
- `Task5_Report` holds `[Company]_Initiation_Report.docx`.

This one-subfolder-per-task arrangement is a recommendation for use during the workflow.

**Part 2: Do the outputs meet the six quality standards?**
- Comprehensive: every minimum requirement is met.
- Detailed: the text gives specific data and examples and avoids generic statements.
- Quantified: numbers and metrics come first.
- Cited: sources are proper and appear as clickable hyperlinks.
- Professional: the formatting is of institutional quality.
- Accurate: every number has been verified and cross-checked.

**Part 3: Did the workflow satisfy the six success criteria?**
1. All 5 tasks were completed in order.
2. Every input verification, meaning the check of a task's prerequisites before it starts, was passed.
3. All quality standards were met.
4. All required deliverables were produced.
5. Numbers cross-check between outputs.
6. The final report is publication-ready.

The parts overlap: the third success criterion is answered by Part 2, and the file list in Part 1 helps with the fourth.